**Where to learn to write a chatbot that connects to MCP servers**

A developer who wants their own LLM-powered chatbot to reach Model Context Protocol (MCP) servers needs to write an MCP client. The goal is a client able to integrate with every MCP server. Understanding how the two sides talk makes that work easier, so it helps to finish the "Build an MCP Server" tutorial first. The guide that then covers the chatbot itself, in version 2026-07-28 of the MCP docs, is titled "Build an MCP client".